**Q: I enabled resumption, yet my request with a strict tool stopped and gave me no token. Is that a bug?**

It can be expected behavior. Turning on Resumable Messages (Claude API beta, header `resumption-2026-10-08`, `"resumption": {"type": "enabled"}`) lets the API pause a turn and return a resumption token for continuing it, but a token isn't guaranteed at every stop. Certain requests have fewer points at which they can pause, and requests that use a strict tool or an output format are examples. Such a request may stop without a token. Write your client so that it resumes only when `stop_details.resumption` has the type `available`, and otherwise checks `stop_reason` to decide what to do.